Background work that Claude Code starts on its own behalf appears grouped under one row, "System tasks", beginning with release 2.1.285. A user who wants to look at the individual items presses Enter on that row, which reveals the folded tasks. The grouped row is part of the view opened by the `/tasks` command.